# Worked example: finding the KMS key behind "prod-us-key"

An engineer knows that her organization has an external key config with the display name `prod-us-key`, and she wants to see which AWS KMS key and IAM role it refers to. She calls List External Keys on the Claude API, authenticating with her API key as a bearer token, and saves the result:

```bash
curl https://api.anthropic.com/v1/organizations/external_keys \
    -H 'anthropic-version: 2026-10-21' \
    -H "Authorization: Bearer $ANTHROPIC_API_KEY" > keys.json
```

In the 200 response, the entry she wants has `display_name` set to `"prod-us-key"`. Its `id` is `ekey_01SDCCSbTxrXDpWc1phhtcfK`, its `type` is `"external_key"`, and its `geo` is `"us"`. The `attachment` field reads `{"type": "attached"}`. Both `created_at` and `updated_at` show `2024-10-30T23:58:27.427722Z`, and `user_profile_id` is `uprof_01SDCCSbTxrXDpWc1phhtcfK`.

The provider details sit one level down, in `provider_config`. She extracts them with `jq`:

```bash
jq '.data[] | select(.display_name == "prod-us-key") | .provider_config' keys.json
```

```json
{
  "kms_arn": "arn:aws:kms:us-east-1:111122223333:key/abcd1234-5678-90ab-cdef-000011112222",
  "type": "aws",
  "region": "us-east-1",
  "role_arn": "arn:aws:iam::111122223333:role/anthropic-cmek"
}
```

Her question is answered by two of these four values. An ARN is an Amazon Resource Name, and `kms_arn` holds the one for the KMS key, while `role_arn` holds the one for the IAM role named `anthropic-cmek`. The other two values give context: `type` is `"aws"`, which marks this as an AWS key, and `region` is `"us-east-1"`. She notes that `geo` (`"us"`) is a top-level field of the key object, whereas `region` lives inside `provider_config`.